**Q: For `agent-builder.yml` in the riv2025-long-horizon-coding-agent-demo, I believe the AWS account number can be looked up while the workflow runs instead of being stored. Is that so?**

It is. The workflow in Anthropic's archived AWS re:Invent 2025 demo has a literal account number in the `--agent-arn` flag of its `invoke_agent.py` call, and LEARNINGS.md offers two ways to remove it. One is to add `AWS_ACCOUNT_ID` as a GitHub Actions repository variable. The other is to derive the value at runtime with the AWS CLI:

```bash
AWS_ACCOUNT_ID=$(aws sts get-caller-identity --query Account --output text)
```

The derived value then fills the `${AWS_ACCOUNT_ID}` slot in the rebuilt ARN of the AWS Bedrock AgentCore runtime.